Bulleted lists under four grouped headings came back for both companies Claude analyzed in Anthropic's market-intelligence example. For AcmeDataCo, one group read:

```text
<weaknesses>
  - Limited advanced analytics compared to established BI tools
  - Scaling issues reported with very large datasets
  - Dependent on third-party cloud infrastructure (AWS)
</weaknesses>
```

The prompt had shown this style inside its example format rather than in a separate instruction. Each of `<strengths>`, `<weaknesses>`, `<opportunities>` and `<threats>` was marked "- Bullet points", and all four were nested in a parent tag named `<swot>`.